Conflict transactions draw entire fairness review, and derivative claims pick up significant procedural elements from demand futility and derivative standing rules. Delaware's framework, for its part, treats the business judgment rule as a presumption and separates the duty of care from the duty of loyalty, placing good faith within loyalty. Anthropic's litigation-legal plugin states these points as the jurisdiction caveat to a baseline element list, the claim-chart skill's template for breach of fiduciary duty.